The coders at a physician group ask their administrator to let Claude check diagnosis and procedure codes for the whole team. She is the Organization Owner, and the feature she needs is the ICD-10 connector. On Claude Team and Enterprise plans, she goes to Organization settings > Connectors, uses the Add button to browse all available connectors, finds ICD-10 Codes, and adds it for her team. A freelance coder who uses Claude as an individual takes a different route: he opens ICD-10 Codes in the connectors directory and connects it to Claude. In both cases the connector's listed name is "ICD-10 Codes", and it gives Claude access to the 2026 ICD-10-CM diagnosis codes and ICD-10-PCS procedure codes.